**What format does `migration/cost-log.tsv` use in the Claude Code Migration Kit?**

The dependency-map prompt has Claude append one timestamped line for the step. If the file is absent, Claude creates it with this header:

```
step\ttimestamp\twall_clock_min\ttokens\tsubagents\tmodel
```

Rows are plain tab-separated values with no `key=` prefixes. Real values go in where they are available, and `unknown` goes in where they are not. The prompt gives this example of a valid row:

```
3	2026-06-11T14:02Z	21	2035336	35	claude-sonnet-4-6
```

The step number and the values will vary from one entry to another, but the format stays the same.